**Q: We keep our books in Xero, not QuickBooks. Does the month-end close in Anthropic's Small Business plugin only work properly with QuickBooks?**

No. The month-end-prep skill in Anthropic's Small Business plugin (in the GitHub repository anthropics/knowledge-work-plugins) treats accounting ledgers as peers, so none of them is the preferred one. Whichever of MYOB, NetSuite, QuickBooks, Xero or Zoho Books is connected runs the close. The close sequence stays the same across all five, and so does the close packet, the document that gets forwarded to accountants and lenders. What varies is the data each ledger can supply. Xero, for instance, provides the P&L (profit and loss statement), bills, invoices and its bank-transaction queue.